The `update` operation for Bundle credentials in the Claude Tag API (beta, Claude Enterprise organizations only) changes a credential stored in a Claude Tag Bundle. A Bundle credential lets Claude call an outside service from Slack. An update can rotate the secret or change the name, the hosts, or the paths. Fields omitted from the request keep their current values. A list included in the request, such as `allowed_hosts`, replaces the stored list.